# Anatomy of an environment-variable credential in Claude Managed Agents

A vault is the credential store of Claude Managed Agents. One kind of credential it holds, `environment_variable`, appears inside the session's sandbox as an opaque placeholder, and Anthropic swaps in the real value at egress, after the request has left the sandbox. This credential type needs Anthropic-managed egress and is not supported with self-hosted sandboxes. Vault credentials are added through the beta SDK namespace, with `client.beta.vaults.credentials.create(...)`.

A complete credential for a Notion API key looks like this:

```json
{
  "display_name": "Notion API key for sandbox",
  "auth": {
    "type": "environment_variable",
    "secret_name": "NOTION_API_KEY",
    "secret_value": "ntn_your-secret-here",
    "networking": {
      "type": "limited",
      "allowed_hosts": ["api.notion.com"]
    },
    "injection_location": { "header": true, "body": false }
  }
}
```

Two fields inside `auth` bound how the secret is used. The first, `networking`, names the outbound hosts for which substitution can happen. It takes either `{"type": "limited", "allowed_hosts": [...]}` or `{"type": "unrestricted"}`, the latter meant for cases where the domains cannot be listed ahead of time. The limited form is strongly recommended, since it keeps the key from ever being sent to an unauthorized host.

The second, `injection_location`, is optional and sits beside `networking`. Its two booleans, `header` and `body`, say where in an outbound request the real value is substituted.

These controls are independent of each other. `allowed_hosts` answers the question of which hosts a substituted request can target. `injection_location` answers which parts of the request receive the secret, and its answer applies across all of the listed hosts. In the Notion credential above, the key is inserted only into headers, and only on requests bound for `api.notion.com`.